**Q: We have a mixed bag of qPCR machines across two benches, and I'm trying to work out which exports will go through a native parser in the instrument-data-to-allotrope skill. What's on the list?**

Four qPCR/PCR entries are listed for this skill, which comes with the Bio-Research plugin in Anthropic's knowledge-work-plugins repository. All four have native parsers in the allotropy library, identified by values of its `Vendor` enum. Applied Biosystems QuantStudio is `APPBIO_QUANTSTUDIO` and takes .xlsx files. Applied Biosystems QuantStudio Design & Analysis has its own value, `APPBIO_QUANTSTUDIO_DESIGNANALYSIS`, for .xlsx and .csv. Bio-Rad CFX Maestro is `BIORAD_CFX_MAESTRO`, for .csv and .xlsx. Roche LightCycler is `ROCHE_LIGHTCYCLER`, and its listed file type is .txt.